**`settingSources` and `setting_sources` in the Claude Agent SDK**

`settingSources` (TypeScript) and `setting_sources` (Python) list the setting sources from which the Claude Agent SDK loads CLAUDE.md instruction files. Default `query()` options enable both `'project'` and `'user'`, so CLAUDE.md loads automatically. Once the option is set explicitly, it has to include every source whose CLAUDE.md is needed. This TypeScript value covers the working directory's file but omits the `'user'` source for `~/.claude/CLAUDE.md`:

```typescript
settingSources: ["project"]
```